**I'm fairly new to this. My agent's app needs a cache and a relational database for integration tests. Does a Managed Agents cloud sandbox come with any?**

It does. In Claude Managed Agents (beta), cloud sandboxes have Redis 7 installed (the server plus `redis-cli`) and PostgreSQL 16 installed (the server plus the `psql` client). Installed doesn't mean started, though: neither server is running by default, so the agent has to start the one it needs before the tests connect.

For something lighter, SQLite is available through language bindings, such as Python's `sqlite3` module:

```python
import sqlite3
```

These databases come with `cloud` environments, which run on Anthropic-managed infrastructure. A self-hosted sandbox has only the databases that your worker provides.